`output_format` is a convenience parameter for JSON outputs, the Claude API feature that controls the format of Claude's response with a JSON schema. Only some SDK methods accept it, with `.parse()` as one example. It is not the API-level name: the canonical parameter is `output_config.format`. When you call `messages.create()` directly, put the format inside `output_config`:

```
output_config: {format: {...}}
```